A contracts specialist is asked to review a purchase of Serval, the Claude-powered service management platform, through Claude Marketplace. He needs to know whose terms the company would be accepting and who stands behind the product claims on the page.

The Claude Marketplace listing for Serval answers both questions. Purchasing, deploying, accessing, or using the product means agreeing to comply with the provider's terms of service. It also means agreeing to the terms of any applicable open source software licenses bundled with the product. On the claims, the listing says providers are responsible for their product descriptions and product content, and that "Anthropic does not warrant provider content is accurate, complete, or error-free." The specialist therefore has the provider's terms and any bundled licenses to read, and the feature descriptions are the provider's statements.